**Q: What happens in the MongoDB Atlas fraud review agent from the Claude Cookbook if the agent asks for a transaction ID that doesn't exist? Exception?**

No exception is raised. In this Claude Managed Agents example, the host-side Python handlers report a missing record as an ordinary result that goes back to the agent. The `get_transaction` handler returns:

```python
{"error": "not_found", "transaction_id": transaction_id}
```

The handler for `hybrid_search_similar_frauds`, the tool that looks up precedent cases, returns the same error plus an empty list under the key it normally fills:

```python
{"error": "not_found", "transaction_id": transaction_id, "similar": []}
```

Both handlers check the result of `coll.find_one({"transaction_id": transaction_id})` and return early when nothing was found.